Copy Any Design, the WeInc plugin in the Claude marketplace that rebuilds a website's design for a user, provides ten tools. In alphabetical order they are `check_domain`, `connect_domain`, `copy_design`, `design_from_screenshot`, `import_design`, `my_websites`, `publish_website`, `read_design`, `refine_design` and `website_details`. All ten names appear under the Tools heading of the plugin's marketplace listing.